**Using the Inference hooks panel as a post-deploy check**

*After each release of our verdict server, I glance at the settings page: zero failures means ship, and a high failure rate would mean the breaker's gone. Good enough?*

Neither reading is safe. The endpoint health panel for Claude Enterprise Inference hooks is best-effort. When Anthropic can't read the counters, it shows zero failures and no errors, with no error of its own, so a clean panel alone doesn't prove that your AI security server is healthy.

**Failures per minute** counts every failure, including network and DNS errors that never trip the circuit breaker (the mechanism that stops enforcement after sustained failures attributable to your server). It can therefore be high while **Circuit breaker tripped** stays empty.